**Do I need an Opus model to have old tool results cleared automatically? I mostly use Haiku.**

No, an Opus model isn't required. The feature is called context editing, and the Messages API offers it for all models. That includes `claude-haiku-5-5` and `claude-haiku-4-5-20251001`, as well as models such as `claude-sonnet-5-6` and `claude-opus-5-6`.

Its status is the same everywhere: context editing is in beta on every model, so choosing a different model doesn't take you out of beta. Send a request to `/v1/messages` with `context_management` and the beta header `context-management-2025-06-27`. The strategy that clears old tool results is `clear_tool_uses_20250919`, and it is applied on the server before the prompt reaches Claude.